**Worked example: moving a Helm MCP tunnel install to the correct tunnel's credentials**

A team runs a Claude Enterprise MCP tunnel on Helm under the name `mcp-tunnel`. The install stored the wrong tunnel ID, its connect token is missing from the correct tunnel's page, and the setup component created its certificate authority (CA). The ID in the values is already edited but not deployed.

An Owner supplies a connect token from the correct tunnel. The operator notes the old Secret's name from `tunnel.connectTokenSecret`, then creates a new Secret:

```bash
(
  printf 'Connect token: '; read -rs TOKEN; echo
  [ -n "$TOKEN" ] && printf %s "$TOKEN" |
    kubectl -n mcp-tunnel create secret generic "tunnel-connect-$(date +%Y%m%d%H%M)" \
      --from-file=connect-token=/dev/stdin
)
```

`kubectl` prints the new name, and the operator puts it in `tunnel.connectTokenSecret`.

Because setup created the CA, the correct tunnel must have space for it within the tunnel maximums. The Owner sees two other unrevoked CAs under **Certificates**, so an unused certificate on that tunnel is revoked. The Owner then provides a setup token, which the operator pastes at this prompt:

```bash
kubectl -n mcp-tunnel delete secret tunnel-setup --ignore-not-found
(
  printf 'Setup token: '; read -rs TOKEN; echo
  [ -n "$TOKEN" ] && printf %s "$TOKEN" |
    kubectl -n mcp-tunnel create secret generic tunnel-setup \
      --from-file=setup-token=/dev/stdin
)
```

The line `secret/tunnel-setup created` confirms the result. Had the install used another name, the operator would have typed it in place of `mcp-tunnel` in each command. A team using Argo CD or `kubectl apply` (Kustomize too) follows the Helm instructions wherever its tool has none of its own.